**Is every hand-written assistant message a prefill?**

*I keep seeing the word "prefill". I write some of the assistant turns in my Claude requests myself. Does that mean I'm prefilling?*

Only if your message comes last. The Claude Messages API lets you author `assistant` messages, and position decides what they are. One placed at the very end of `messages` is a prefill. One placed anywhere else, such as between two `user` messages, is not.

A prefill controls how Claude's response begins. Typical uses are opening in a fixed format and skipping a preamble. For instance, ending `messages` with `{"role": "assistant", "content": "The answer is ("}` sets up a multiple-choice letter.

Model support is limited: Claude 4.5 and earlier models accept a prefill unless they're retired on your platform, and all other models return a 400 error.